Personal Finance in Claude can look for oddities in a user's accounts on request. When the user asks whether anything looks off, Claude reads across every bank and card account that has been connected and can point to items that are easy to miss. Anthropic's examples are charges that hit twice, unexpected fees, and a bill that has crept up all year.